**Q: What `max_tokens` for agentic coding on Claude Opus 5.6?**

Use 128,000, and stream the response.

```json
{"max_tokens": 128000}
```

The number is that high because thinking draws on the same budget as the visible output. Claude Opus 5.6's thinking counts toward `max_tokens` even when it isn't returned to you, so a limit sized only for the code and text you expect to see can run out early and cut off a long turn. In the Java and PHP SDKs the parameter is `maxTokens`, and in C# and Go it is `MaxTokens`. How much the model thinks is governed mainly by `output_config.effort`, which defaults to `medium`.